**Q: Claude Tag says our Slack workspace is already connected to a different organization. How do I take it over?**

You can't override it from your side. A workspace pairing links a Slack workspace to one Claude organization at a time, and moving it starts with the organization that currently holds it. An Owner in that organization must disconnect the pairing first. Until they do, Claude Tag keeps refusing your new pairing as already connected to a different organization. After the disconnect, you can pair the workspace with your own Claude organization. Once the pairing has moved, any changes that the previous organization's admins make in their settings no longer reach that workspace.